Not every name in this query is a field of the Compliance API Activity Feed:

```sql
type == "org_security_control_attestation_updated"
AND actor.type != "system_actor"
AND NOT (actor.type == "user_actor" AND actor.user_id IN allowed_user_ids)
```

`type`, `actor.type` and `actor.user_id` are feed fields, while `allowed_user_ids` is a list you maintain. Apart from feed fields and your own lists or aliases, the only other name used is `stored_at`, meaning when you stored an activity. The syntax follows no specific query language and accompanies a plain-language description, which is the format of each sample Security posture detection rule.